Zencoder integrated the Claude Code SDK across its entire agent suite, according to Anthropic's case study on the company. The suite includes coding and unit testing agents, as well as specialized agents for tasks like migrations, documentation and team-specific workflows. It also includes Zentester, Zencoder's end-to-end testing agent, which uses UI test automation to validate entire user flows.